An analyst who wants a second look at a piece of work before stakeholders see it needs to know whether the numbers are accurate, whether the method holds up and whether bias has crept in. Anthropic's Data Analyst plugin, found in the GitHub repository anthropics/knowledge-work-plugins, has a skill for this review that returns suggested improvements along with a rating of confidence. That skill is validate-data, and the command is `/validate-data <analysis to review>`.